A developer at a logistics firm keeps a spreadsheet of every outside tool that holds a copy of the company's Claude API key. A new route-planning app that runs Claude on the firm's behalf would be another row, and he wants a way to pay for its usage without giving it a secret.

Where the app offers it, linked billing (a beta feature of the Claude Console, not yet available in every app) replaces key sharing with an approved connection. A user with the Admin or Billing role clicks the app's link button, signs in to Claude, and authorizes the app to bill the organization for the Claude requests it makes for them.

The app never receives the organization's API key. It also never receives the Claude password of the person who signs in. Anthropic bills the organization directly for Claude usage in that app.